**The role of `span.model_request_end` in Claude Managed Agents runtime code**

`span.model_request_end` is where Claude Managed Agents reports usage. A session is one run of a hosted agent, and the client follows it by reading an event stream that it opens before sending the kickoff event. Among the events that runtime code handles, this is the one to read for usage information. In language-neutral pseudocode:

```text
on span.model_request_end:
    record the usage
```